Every idea write-up arriving at a publishing company's product team has a different shape, and the tech lead wants them consistent without policing each one. Anthropic's AI-native SDLC playbook suggests an organization-wide template for `intent.md`, the proto-spec an originator writes with Claude. The template can be encoded as a skill, the playbook's way of encoding repeat processes for Claude, set up by a technical team member and signed off by a lead. It can cover the problem, proposed outcome, affected users and systems, constraints, and open questions. The playbook's example file uses these headings:

```markdown
## Problem
## Proposed outcome
## Affected users and systems
## Constraints
## Open questions
```

Originators then ask Claude to write the result of their brainstorm using that template.